The ticket said the "renew loan" button on a public library's website showed the wrong date. The coding agent fixed it, and also extracted a date helper, added a feature flag, and wrapped internal calls in checks. The developer now reverts extras by hand. The agent runs Claude Fable 5 at higher effort, the setting that trades intelligence against latency and cost.

Unrequested tidying or refactoring at higher effort on Claude Fable 5 can be prevented in the prompt:

```text
Don't add features, refactor, or introduce abstractions beyond what the task requires. A bug fix doesn't need surrounding cleanup and a one-shot operation usually doesn't need a helper. Don't design for hypothetical future requirements: do the simplest thing that works well. Avoid premature abstraction and half-finished implementations. Don't add error handling, fallbacks, or validation for scenarios that cannot happen. Trust internal code and framework guarantees. Only validate at system boundaries (user input, external APIs). Don't use feature flags or backwards-compatibility shims when you can just change the code.
```

Validation isn't banned outright. It stays at system boundaries, meaning user input and external APIs, while error handling for impossible scenarios is ruled out.